The data-visualization skill in the Data Analyst plugin of Anthropic's anthropics/knowledge-work-plugins repository warns against stacked bar charts that hold many categories. Although the skill names the stacked bar as its best chart for part-to-whole composition, it notes that with many categories the middle segments are hard to compare. In that case it recommends small multiples or grouped bars instead.